The `noindex` robots meta tag is a rule that tells Anthropic's search partners not to index a site's content. Because the partners don't index it, they don't send it to Anthropic in response to a web search query, and it will not appear in Claude outputs that use web search. The tag is applicable to all content types. It doesn't restrict access: other web pages can still link to the content and send visitors to it, and users who have a link can still visit it directly.